Persisted events in Claude Managed Agents have type strings shaped like `{domain}.{action}`, along with their own `id` and `processed_at`. Code that handles a stream with event deltas (beta) enabled will meet two event types that fit neither pattern. Each refers only to the `id` of the event being previewed and has no identifier or `processed_at` for itself. Those two types are `event_start` and `event_delta`.